# Questions and answers: API keys in the Claude Console and the Admin API

**Where does a user view or create their own Claude API keys?**
That is done on the API keys page in the Claude Console.

**What is the Retrieve API Key endpoint for, then?**
Retrieve API Key, `GET /v1/organizations/api_keys/{api_key_id}`, belongs to the Admin API and is intended for programmatic key management. Given a key's ID in place of `{api_key_id}`, it provides information about that one key in the organization.

**Which credential does Retrieve API Key need?**
An Admin API key is required.

**Can Retrieve API Key be used to recover a key's secret?**
It cannot, because the endpoint never returns the secret value.

**What types of API key does the Claude API's beta organization API distinguish?**
`BetaAPIKeyType`, which gives the type of an API key, has four possible values: `"user"`, `"service_account"`, `"legacy_workspace"` and `"legacy_admin"`.

**How does the beta organization API describe a creator?**
It uses the `BetaAPIKeyCreatedBy` object, which has two fields. The string `id` identifies the actor that created the object, and `type` states what kind of actor that was, either `"user"` or `"service_account"`.

**Do the key type and the creator type offer the same values?**
They share `"user"` and `"service_account"`. `BetaAPIKeyType` additionally allows `"legacy_admin"` and `"legacy_workspace"`, which are not options for the `type` field of `BetaAPIKeyCreatedBy`.